Some admin sign-ins to a Claude Console organization are refused with a message saying that signing in without an API key isn't allowed. You can still get a management token from the `ant` CLI, at the cost that it has no ability to call Claude. When `ant auth login --profile admin --admin` fails with `This organization doesn't allow signing in without an API key`, repeat the sign-in sequence, dropping the `--admin` flag and passing `--scope "org:admin"` instead.